Without streaming, a self-hosted Claude Managed Agents server whose failures are limited to long replies needs longer read timeouts along the path to the model. Imagine a server on the `gateway` provider with the `vertex-raw-predict` format, where streaming is off by default, and a proxy whose read timeout is much shorter than 20 minutes. Both the model gateway and its proxies should be raised to the same figure as the server's `limits.model_call_timeout` setting, which is 20 minutes unless it was changed.